**Questions about `subject_prefix` in Claude API federation rules for Microsoft Entra identities**

Workload Identity Federation lets an Azure workload trade a Microsoft Entra token for an Anthropic access token. A federation rule states which tokens are accepted, and `subject_prefix` is the rule field that matches the token's `sub` claim.

*Does `subject_prefix` replace the `claims` map?*
It can. A rule may match the subject with `subject_prefix` alongside the `claims` map or in place of it.

*A prefix normally matches many strings. How can it identify one workload?*
Entra `sub` values for these identities are canonical GUIDs of fixed length. A prefix containing all 36 characters of the object ID leaves nothing to vary, so exactly one subject matches. The guarantee comes from Entra's subject format and is not a general property of `subject_prefix`.

*Is it better to use `claims.oid`?*
The two are equivalent when both carry the managed identity's full object ID. The Claude Console wizard sets both.

*Can a shortened prefix be used?*
Never use one. A wildcard or partial-GUID `subject_prefix` matches more identities than intended and authorizes every managed identity and service principal in the tenant.

*Don't `audience` and `tid` narrow things enough?*
They do not identify a workload, because each identity in the tenant is able to request a token for the registered Claude API audience. A rule lacking an `oid` (or `azp`/`appid`) match has the same tenant-wide reach.

*Does the token version affect these matches?*
The `oid`, `sub` and `tid` claims have identical values in v1.0 and v2.0 Entra tokens. Version 1.0 changes four other things: the issuer URL, the wizard's **Token issuer** selection, the audience value and the name of the client ID claim.